Callum logs every request his agent makes to run a command outside its sandbox. The logging sits in the permission callback he wrote. One day he finds that a `curl` command ran unconfined and left no log line.

This is expected in the Python Agent SDK. With `allowUnsandboxedCommands` enabled, the model asks to leave the sandbox by setting `dangerouslyDisableSandbox: True` in the tool input, and Claude Code evaluates permissions for the request. Some of these requests never reach the `can_use_tool` handler. For example, Claude Code skips the handler when an allow rule like `Bash(curl *)` approves the command.

Callum's project had exactly that rule. He can't treat `can_use_tool` as a checkpoint that sees every unsandboxed request, and he should review his allow rules alongside it, since commands run this way have full system access.